**Q: I was looking at the finance assistant demo (copilot-kit-ag-ui in anthropics/claude-quickstarts), and it seems to send only the latest user message on each run, not the whole chat history. Is that really how it works?**

A: Yes. The demo uses Claude Managed Agents, where sessions keep the conversation state server-side, so each run sends only the newest user message. Anthropic hosts both the agent loop and the container the agent works in.

The quickstart has one agent, `financial-assistant`, running on `claude-fable-5`. It has the built-in toolset of bash, files and web search, which lets it pull current rates and run real calculations in its own workspace.